**Hi all, I'm writing an MCP server for our self-hosted Claude Managed Agents setup, and its output ranges from tiny to huge. What actually happens as responses get bigger? Rejected, trimmed, something else?**

Both rejection and trimming happen, at different sizes.

* **Over 8 MiB:** the self-hosted server refuses the Model Context Protocol (MCP) response. The model reads an error and never gets the tool's result.
* **Long, but within 8 MiB:** the server stores the result, up to 8 MiB, yet it is shortened for the model, which might read only part of it.

So a 15 MiB reply produces an error, whereas a 4 MiB reply is accepted but may be only partly read. Operators who want less stored can lower `mcp.max_result_bytes` in the MCP server settings.